A help desk technician disables a departing contractor's Microsoft account. She then hears that Claude Desktop's Microsoft 365 tokens can last more than a day, and wonders whether the contractor's laptop keeps its access until tomorrow.

The answer depends on `continuousAccessEvaluation`, a value on the built-in Microsoft 365 entry (`"server": "microsoft365"`) of `managedMcpServers`, added in Claude Desktop v1.49585.0 (2026-09-08). When it is `enabled`, the default, the bundled connector requests Microsoft Graph tokens capable of Continuous Access Evaluation. They live up to about 28 hours, but they are cut off within minutes when an administrator revokes sessions or disables the account.

A further cutoff applies only where the tenant enforces a location or compliant-network Conditional Access policy: using the token from outside that network also ends it within minutes. With `disabled`, the connector keeps standard one-hour tokens instead.